**OAuth Client Credentials extension for MCP**

OAuth Client Credentials is an official Model Context Protocol (MCP) extension, identified as `io.modelcontextprotocol/oauth-client-credentials`. It provides machine-to-machine auth without an interactive user login. A client uses it only if both the client and the server declare support in the `extensions` field of their capabilities. Support for this auth extension is tracked separately from the core MCP authorization features, and the latest implementation status is found in its specification and the `modelcontextprotocol/ext-auth` repository.